A doctoral student named Ines runs out of her Claude Pro allowance well before the week ends while revising thesis chapters. She wants to know how much more room the $200-per-month web subscription would give her, and whether switching between models would let her avoid a cap.

The Claude Ultra plan includes 10 times the Pro plan's usage every week. That is a large increase, but the plan still has limits. It has two weekly ones: a usage limit that applies across all models, and a separate weekly limit for Fable.

Because the first limit covers every model, changing models doesn't take Ines outside it. If she leans on Fable for her revisions, she has that second weekly limit to keep in mind too. Anthropic may also apply additional usage limits at its discretion to manage capacity.